**Won't context editing wipe out what my Claude agent has saved to memory?**

No. The two Claude API features work on different things. Context editing clears short-term content in the conversation, namely old thinking blocks (`clear_thinking_20251015`) and old tool results (`clear_tool_uses_20250919`), to save tokens. The memory tool (`memory_20250818`) writes files to storage that your application controls. Those files stay intact after clearing, persist across sessions, and remain available for Claude to query.

In the Claude Cookbook demo for Claude Sonnet 4.6, dated May 22, 2025, context editing cleared thinking turns during a three-file review session, and the memory file `/memories/review.md` was still present afterward. That tutorial described both memory and context management as beta.